# Questions and Answers: Nano Banana 2 Beside Seedream and Seedance in QuickDesign

*What is Nano Banana 2?*
In the QuickDesign skill, shipped in the `quickdesign` plugin of anthropics/claude-plugins-community, it is the `image_edit` model with slug `nano-banana-2`. The page `nano-banana-2.md` identifies it as Gemini 2.5 Flash Image, lists its provider as fal or kie and gives it primary status.

*What role does the skill assign to it?*
It is the default for image edits, angle changes, state changes and product compositions built from several references. The skill describes it as fast, cheap at about 12 credits per 2K edit, and the canonical pre-stage for any UGC (user-generated content) video that needs a custom first frame.

*When does `seedream-v4.5` replace it?*
The skill allows the swap when a tight budget coincides with a simple identity-pin edit that needs no fidelity for fine print or brand text. It credits Nano Banana 2 with better handling of brand text at a slightly higher cost.

*What syntax does it share with Seedance R2V, the reference-to-video model?*
Both use labels of the form `@Image1`. Nano Banana 2 assigns them in the order that the repeatable `--reference-image` flag is passed, for up to about 5 images. It also understands plain wording such as "the first image / second image", but the skill says to keep `@Image1` so that prompts stay consistent across the pipeline.

*Do the two models share a prompting principle?*
According to the skill, they do. Re-describing unchanged details at length works against the reference image in Nano Banana 2, as it does in Seedance. The prompt should state what changes in action, state or setting. "Same person, same outfit, same setting — now without the crystal in mouth" is said to work better than repainting everything.